**Two teammates disagree: one says cursors on the Compliance API Activity Feed allow bigger pages and richer events, the other says time windows do. Who wins?**

Neither of them. The Activity Feed in Anthropic's Compliance API returns identical `Activity` objects whether you use window polling (ranges bounded by `created_at.gte` and `created_at.lt`) or cursor-driven incremental reads (a cursor saved from one response and sent on the next request).

The constraints match as well: `limit` tops out at 5,000 per page, activities are queryable within 1 minute and retained for 6 years, and requests share 600 per minute per parent organization. The real difference is the state your client persists between calls, so decide based on whether you prefer stateless workers or can durably store a cursor.